A script at a board-game publisher is meant to collect one former employee's recurring agent jobs so they can be archived. Its first test returns jobs from the whole company.

On a self-hosted Claude Managed Agents server, filtering scheduled deployments by creator takes two things. The person's subject from the identity provider goes, percent-encoded, in the `created_by_ids[]` query parameter; a subject of `idp|4821` becomes `created_by_ids[]=idp%7C4821`. The request must also send both betas, `managed-agents-2026-04-01` and `self-hosted-2026-12-01`. Without both, the server lists everyone's deployments, which is what the script saw. Before archiving, confirm each result names that person as creator.

The employee also held the server API key, so a second query with `server` as the subject lists the deployments created with that key for review.